How does a password get from an operator's shell into Claude Managed Agents without being typed into a `.tf` file? An engineer at a solar panel installer asks this while wiring a scheduling agent to the company's dispatch system with the Anthropic Terraform provider, which is in beta.

The provider accepts secrets through write-only arguments, whose names end in `_wo`. They need Terraform 1.11 or later. He starts with an ephemeral variable:

```hcl
variable "dispatch_password" {
  type      = string
  ephemeral = true
}
```

He assigns `var.dispatch_password` to the resource's `_wo` argument and sets the matching `_wo_version` argument alongside it. The exact argument names appear on the resource's page on the Terraform Registry. When the dispatch password changes later, he supplies the new value and changes `_wo_version`, because changing that version is how the provider is told to send a new secret.